Aura Intelligence optimized its technical operations with Amazon Bedrock's prompt caching and vector search capabilities, Anthropic's case study reports. Automated scaling and pay-per-use pricing let the company efficiently expand its multilingual content classification while maintaining accuracy across languages. Because everything stayed within AWS infrastructure, Aura maintained robust security as it scaled its AI capabilities, which it runs with Claude in Amazon Bedrock.